A developer building a warehouse inventory assistant labels each connected tool server with its address, so one entry is simply named `localhost:8080`. Requests through the MCP connector succeeded on Claude Opus 5.5. On Claude Opus 5.6 the same configuration returns a 400 error.

The server name is at fault. With the MCP connector, Claude Opus 5.6 rejects some names that Claude Opus 5.5 accepts, and `localhost:8080` fails because it contains a colon. A short name built only from ASCII letters, digits, hyphens, and underscores needs no change, so something like `inventory-db` fits the safe pattern.

Names outside that pattern aren't all known to fail. The developer should test each one against Claude Opus 5.6 and rename the server if the API rejects it. If a rename changes the request's tools, it should be applied in new conversations, because editing earlier turns returns an error by default on this model.